**Bringing compliance operations into Claude**

Someone who wants to run compliance operations from inside Claude can do so by linking a Sumsub account to it. That account connection is the basis of the Sumsub integration, which appears in the Claude marketplace at claude.com/marketplace/plugins/sumsub. Three aims make up the tagline shown under the Sumsub name there: "Verify identities, businesses, and prevent fraud."